An error on every request to `claude-3-opus-20240229` is expected, because that model left service on January 5, 2026. Anthropic pointed users to Claude Opus 4.5, released November 24, 2025, as a significantly more intelligent replacement costing a third as much. The External Researcher Access Program takes requests from researchers who want continued API use of the retired model, Claude Opus 3.